`OrHash` is a type alias in the Anthropic Ruby SDK that lets plain Ruby hashes serve as the text blocks of a system prompt. This keeps Claude API prompt caching compact: `system_:` takes an array of text blocks, each written as a hash literal, and the last block in the array gets the `cache_control` marker.

```ruby
message = client.messages.create(
  model: :"claude-opus-5-6",
  max_tokens: 16000,
  system_: [
    { type: "text", text: long_system_prompt, cache_control: { type: "ephemeral" } }
  ],
  messages: [{ role: "user", content: "Summarize the key points" }]
)
```